"How long can we count on this model?" asks the museum's procurement officer. A contractor has built the museum an exhibit guide that answers visitors' questions with Claude Opus 5.5, and the maintenance agreement needs a date in it.

The contractor can cite two dates from the model's availability details. Anthropic released Claude Opus 5.5 on September 22, 2026, and its retirement will come no sooner than September 22, 2027. The second date is a lower bound. It marks the earliest possible retirement, and it is not an announced shutdown day. The agreement can therefore treat `claude-opus-5-5` as safe from retirement until September 22, 2027. Because Claude Opus 5.5 is already a legacy model, the contractor also adds a line item for evaluating Claude Opus 5.6, the current Opus model.